# Division of labor: what the agent author decides and what the server operator decides

Self-hosted Claude Managed Agents, which you request through your Anthropic account team, separates two jobs. The agent author picks a model. The server operator picks the service that runs it.

**The author's part.** An agent definition names its model with a Claude API ID such as `claude-opus-5-6`. The author writes no cloud-specific name, because the server converts the ID for whichever provider is configured. As long as that provider serves the model, the definition needs no edits.

**The operator's part.** The operator sets `inference.provider` in the server's settings file and supplies the matching credential. Doing nothing keeps `anthropic`, which reaches the Claude API using `ANTHROPIC_API_KEY`. Choosing `bedrock` means Amazon Bedrock and an AWS credential, while `vertex` means Claude Models on Google Cloud (Google managed) and Google Application Default Credentials. With `foundry`, calls go to Microsoft Foundry under a Foundry API key or Microsoft Entra ID. The last value, `gateway`, targets a model gateway that the organization runs, using a key or token it accepts.

**Where the two jobs meet.** An author may name a model that came out after the server's release, and the operator might then have to add it to the server's settings. On Amazon Bedrock, the server reads Bedrock's model lists so that agents can use such newer models. That reading requires `bedrock:ListFoundationModels` and `bedrock:ListInferenceProfiles` on resource `*`. An operator can turn it off by setting `inference.list_models` to `false`.